An amber node, filled with #fef3c7 (amber-100), marks an Express route, a piece of middleware or a handler in a light-themed code map, meaning an interactive HTML view of codebase architecture. This pairing of color and content comes from `code-map.md`, the code-map template in Anthropic's Playground plugin (GitHub repository anthropics/claude-plugins-official), where the amber-100 fill belongs to the layer called Server/API.